**Q: My pitch is basically "people struggle with expense reporting." That counts as a hypothesis I can go test, right?**

Not by the standard in Anthropic's Founder's Playbook for AI-native startups, which uses that very sentence as its example of a mere observation. The guide tells founders in the Idea stage, its research phase before building, to get specific before they get moving. Its illustrative testable version names who has the problem, what it costs them, and why. The people are finance managers at mid-market companies. The cost is hours each week spent reconciling submissions. The cause is that their current tools don't integrate with their accounting software. Your statement becomes testable once it carries that kind of detail.